None of the individual messages in a recipe planner's conversations is long, and its developer, who uses Claude Haiku 4.5 through the Claude API, worries that they are all too small for Claude to store and reuse its work on them.

Prompt caching does have a minimum content length, and it depends on the model. For Claude Haiku 4.5, content must be at least 4,096 tokens long to be cached. The minimum applies to the sum of all messages and blocks being cached, not to individual blocks. If the developer puts the cache breakpoint (`cache_control` set to `{"type": "ephemeral"}`) on a later message, everything up to it counts together: five messages of 1,000 tokens each total 5,000 and pass the minimum. A lone "Hi there!" is far too short. Content under the minimum is processed without caching and returns no error.